A consultant supports two clients whose Claude Enterprise connections hold a wrong address: a tile importer on Kubernetes and a tutoring center on Docker Compose. She has edited both configs and wants to know where the installer saved the old value.

The setup component of a Claude Enterprise MCP tunnel stores the domain at its first run. With a setup-issued server certificate, you remove that stored domain.

On Helm it is the `tunnel-domain` key of the `mcp-tunnel` Secret:

```bash
kubectl -n mcp-tunnel patch secret mcp-tunnel -p '{"data":{"tunnel-domain":null}}'
```

After this patch, new pods can't start until setup passes. An install with another name uses that name in place of `mcp-tunnel`.

On Docker Compose it is a file in the first host's deployment directory:

```bash
sudo rm data/tunnel-domain
```

On both platforms, run setup immediately after the removal.